**Stored responses can't separate your spend from your customer's**

An archive of successful Claude API responses holds no answer to the question of which organization paid for each one. Under Linked billing (beta), an app can charge a request to a customer's Claude organization or pay for it itself, and neither kind of response names the payer. The distinction has to be captured on your side, request by request. The ones to record in your own logs are those whose `billing_policy` sets `bill_to` to `"user_profile"`, the value that bills the linked customer.